**Briefing: Anthropic's "Cowork and plugins for finance" announcement**

Anthropic's announcement "Cowork and plugins for finance" presented updates to Cowork aimed at financial services. Four things were announced together:

1. Claude working across Excel and PowerPoint.
2. Five new finance plugins built by Anthropic.
3. New MCP connectors for FactSet and MSCI, which give Claude direct access to those institutional data platforms.
4. Plugins created by two partners, LSEG and S&P Global.

**Cross-app work.** Claude can move between Excel and PowerPoint and carry context from one app to the other. Retrieving data, updating a model and building a deliverable are handled as one continuous task. According to Anthropic, the result for finance professionals is that an end-to-end workflow, starting with research across market data providers and ending with an updated model and a finished deck, can take place in a single session with no switching of tools.

Anthropic illustrated the feature with an equity analyst who asks Claude to analyze earnings, update a financial model and build a summary slide, all without changing tools. The company says that when inputs change, Claude automatically updates the rest of the workflow.

**Anthropic's own plugins.** Anthropic describes each finance plugin as bringing the domain expertise, expected output quality and workflow patterns relevant to how a given function operates. The five it developed are:

- financial analysis
- investment banking
- equity research
- private equity
- wealth management

At the time of the announcement, all five were available in Anthropic's public finance plugin repository.